**Comparing Operations Across Resources in the Stytch MCP Server**

The Stytch MCP Server, offered through the Stytch plugin in the Claude marketplace, does not give every resource the same set of operations. The table sets four resources side by side, with each cell holding the name of a tool, which is an operation that an AI assistant can call.

| Resource | Create | Retrieve all | Update | Delete |
|---|---|---|---|---|
| Redirect URLs | `createRedirectURL` | `getAllRedirectURLs` | `updateRedirectURL` | `deleteRedirectURL` |
| Email Templates | `createEmailTemplate` | `getAllEmailTemplates` | `updateEmailTemplate` | `deleteEmailTemplate` |
| Public tokens | `createPublicToken` | `getAllPublicTokens` | none listed | `deletePublicToken` |
| Secrets | `createSecret` | none listed | none listed | `deleteSecret` |

Redirect URLs and Email Templates are the most fully covered, each with four tools spanning creation, retrieval, update and deletion. Public tokens have three tools, since the Stytch listing includes no update tool for them. Secrets have the smallest set of the four: the listing shows only `createSecret` and `deleteSecret`, with no tool for retrieving or updating secrets.

The names follow a consistent pattern. Each begins with a verb (create, getAll, update or delete) followed by the resource, and the getAll tools use the plural form of the resource name, as in `getAllPublicTokens` and `getAllEmailTemplates`.